The Claude Sonnet 5 system card is an Anthropic document that covers two subjects for that model: its safety evaluations and its deployment decisions. It is hosted on the anthropic.com site rather than on platform.claude.com, at https://www.anthropic.com/claude-sonnet-5-system-card. The model it describes, Claude Sonnet 5, was released on June 30, 2026 and is called on the Claude API with the ID `claude-sonnet-5`.